**Q: I'm new to slash command files and just opened `fact-check.md` in the claude-agent-sdk-demos research agent. What's the block at the top, and how does my claim get into the prompt?**

That block is YAML frontmatter, the metadata set between two `---` lines at the start of the file. It holds two fields, a `description` and an `argument-hint`, and the prompt begins right after it:

```
---
description: Fact-check claims or verify information
argument-hint: "<claim or statement to verify>"
---

Fact-check the following claim: $ARGUMENTS
```

Your claim enters through `$ARGUMENTS`, a placeholder in the line "Fact-check the following claim: $ARGUMENTS". When you run `/fact-check <claim>` in the research agent, the claim you supply is inserted at that spot, and the verification process written below it applies to that claim.